**Server-side fallback from Claude Sonnet 5.5 is a downgrade**

A server-side fallback from Claude Sonnet 5.5 to Claude Sonnet 5 is treated by preserved thinking like any other downgrade, that is, a move to a model that cannot read the earlier model's `thinking` blocks. Claude Sonnet 5 does not read Claude Sonnet 5.5's blocks, so they are left out under the reason `model_binding_mismatch`. The request itself goes through with a 200, and choosing `"error"` over `"drop_block"` for `prefix_mismatch_behavior` makes no difference to that status.